**More validation is always safer, no? Why would a prompt for Claude Opus 4.5 or Claude Opus 4.6 ask for less of it?**

Because those two models tend to overengineer, and Anthropic's sample prompt against that habit treats checks for impossible situations as part of the excess. It doesn't remove validation. It confines validation to system boundaries, the places where outside data enters, such as user input and external APIs:

```text
- Defensive coding: Don't add error handling, fallbacks, or validation for scenarios
that can't happen. Trust internal code and framework guarantees. Only validate at system
boundaries (user input, external APIs).
```

Under this rule, Claude still checks a submitted form or a third-party API response. It relies on internal code and framework guarantees elsewhere, and leaves out error handling and fallbacks for cases that cannot occur.